**Q: My calendar, email and CRM are connected to Claude. Should I test it on something I've never had time to attempt?**

A familiar task can make a good first try. Choose one you've done several times before, because you already know what a good result looks like. A quarter-end territory review works well, since it involves gathering facts and completing analysis that you can judge. Ask Claude for a review deck, which others such as your manager can comment on slide by slide before the meeting. You can also request a customer one-pager: a designed page built from the same account facts, with the internal numbers left out.